Automated Documentation is a Claude Code best practice at Brex, described in Anthropic's October 2025 article on the company. Brex's Product AI team implemented CI/CD checks that verify when code changes might make documentation outdated and then prompt updates. Hércules Gimenes, Software Engineering Lead on that team, emphasized the value: "Having up-to-date documentation is something you can trust—it's so powerful." Claude Code is Anthropic's agentic coding solution.